**Q: I figured audit logging for MCP tasks was purely the server's job. My client just sends requests and polls, so it has nothing to record, right?**

The tasks proposal asks something of both sides. SEP-1686 (Tasks, created 2025-10-20) has recommendations for requestors, the party that sends a task-augmented request, and in your setup that is your client. A requestor SHOULD log task lifecycle events, both for debugging and for audit purposes. It SHOULD also track task IDs along with the operations they belong to, so that an ID can be traced back to the tool call or other request behind it.

Receivers have a separate list covering creation, completion and retrieval events. SEP-1686 is a historical record of the experimental tasks feature in the `2025-11-25` Model Context Protocol specification; the current specification holds the authoritative requirements.